**Where does the MCP weather example get its data?**

*Q: Curious about the TypeScript weather server in the MCP quickstart: whose weather data is it, and does it send anything special with its requests?*

The data comes from the National Weather Service (NWS) API. Near the top of `src/index.ts`, the TypeScript Model Context Protocol (MCP) quickstart defines the base URL and a user agent string:

```typescript
const NWS_API_BASE = "https://api.weather.gov";
const USER_AGENT = "weather-app/1.0";
```

Its request helper, `makeNWSRequest`, then builds two headers and passes them to `fetch`:

```typescript
const headers = {
  "User-Agent": USER_AGENT,
  Accept: "application/geo+json",
};
```

Each request through the helper therefore identifies itself as `weather-app/1.0` and asks for `application/geo+json` in the `Accept` header.